An advisor whose clients hold private investments uses one platform for portfolios and alternative investments, alongside a custodian that shows some of the same figures. She wonders what Claude reads, and when. The `/pre-meeting` skill in Anthropic's Claude for Financial Advisors plugin forbids any read of the overlapping data, by either system, dispatched or inline, until she answers which system is the book of record.

Suppose she names the custodian, and her portfolio system (source 2) is also an alts platform. Her answer sends three reads: the custodian's shared-group read, source 2's narrowed read, and the held-away alts check's read to that same platform. The narrowed read asks only for what the custodian source narrows it to, and it never asks for balances or a household total to reconcile against.